**Editing exercise: tightening the claims in a Claude API latency draft**

The sentences below come from an imaginary draft about speeding up a Claude API application, with illustrative numbers. Each is followed by a correction. "The eval" is the project's task set that scores answer quality.

*Draft:* "Latency fell 18% on ten of the eval's tasks."
*Fix:* A slice is acceptable when the budget can't hold repeats on the full eval, but its result is a direction: "latency moved down on a ten-task slice". State the number of tasks and runs.

*Draft:* "One run confirms the improvement."
*Fix:* A single run is indicative only, and the text has to say so.

*Draft:* "Trimming the prompt accounts for a tenth of the final speed-up."
*Fix:* The changes here were each timed separately, so report the trim's own measured ratio and label it as measured alone.

*Draft:* "All edits are in the attached diff."
*Fix:* Split it into one diff per change, so that each effect can be told apart.

*Draft:* "Diff 2 is measured: we timed it."
*Fix:* The *measured* tag requires both a timing and a check on the eval. A change that was timed at most is tagged *quality not checked*. The third available tag is *proposed*.

*Draft outline:* what was tried, assumptions, results.
*Fix:* Reorder and complete it as today's speed, results, what was assumed, where the time goes, what was tried, and finally what's left with the next step. In "what was tried", list the options looked at and what happened with each one.